A credit analyst knows how much a payments company earned last year but cannot explain who pays it, for what, or how dependent it is on a few large accounts.

Those questions open Step 2, Business Model Analysis, in the company research workflow of the initiating-coverage skill, which Anthropic publishes in its anthropics/financial-services repository on GitHub. The step first maps revenue streams: what the company sells, how it is priced (subscription, transaction, license, etc.), who pays, and what typical deal sizes are.

It then turns to customer segments. The researcher records the split among enterprise, SMB (small and medium business) and consumer buyers, the industries served, the geographic distribution, and customer concentration, looking at the top 10 customers. That last item addresses the analyst's concern about large accounts.